**Shell recipe: capturing both diffs when you edit a harness file**

Use this recipe when you change a file in a Claude app's harness, such as a prompt, and want the claude-api skill's eval report to show the edit. It assumes a git repository, a prompt at `prompts/system.txt` with no uncommitted changes, and a non-baseline variant directory `v2/`. Adjust the paths to match your layout.

```sh
cp prompts/system.txt v2/system.before.txt   # before editing
# edit prompts/system.txt
cp prompts/system.txt v2/system.txt          # after editing
git diff -- prompts/system.txt > v2/change.patch
```

The two `cp` commands create the snapshot pair. The pattern is `<name>.before.<ext>` for the earlier version and `<name>.<ext>` for the later one, both dropped in the variant directory. Repeat them for each file you touch.

The last command creates `change.patch`, a unified diff of the edited harness files. It is cut against your real source paths, so the command names `prompts/system.txt` and not the copies in `v2/`.

Both outputs are needed because they feed different views. The diff shown in the report's Harness Changes panel comes from `change.patch`. The cumulative diff against the baseline comes from the snapshot pairs.

Finish by writing `v2/change.md`, which states what changed and why. It gives the Harness Changes panel its rationale; without it, a reader sees that a metric moved but cannot tell what caused the movement.

Skipping these steps triggers no failure. The report builder does not raise an error for absent change files, and the only sign is an empty Harness Changes panel.